The `settings` and `env` options of the Claude Agent SDK carry the switches that turn off Claude Code's built-in context. Settings keys such as `includeGitInstructions` go through `settings`, an option with that name in both TypeScript and Python. Environment variables such as `CLAUDE_CODE_DISABLE_CLAUDE_MDS` go through `env`. In TypeScript, `env` replaces the inherited environment, so spread `process.env` into it:

```typescript
options: {
  settings: { includeGitInstructions: false },
  env: { ...process.env, CLAUDE_CODE_DISABLE_CLAUDE_MDS: "1" }
}
```